**Why a user authorizes Sentry twice**

Listing a user's Sentry orgs and projects during setup and letting a scheduled agent reach Sentry later are two jobs, and each gets its own authorization. The setup job runs through the Sentry plugin's MCP OAuth, reached by signing in with `/mcp`, and that credential stays with Claude Code, which never exposes it. The scheduled job relies on a vault credential of type `mcp_oauth` that Anthropic keeps refreshed for the Managed Agent. This deliberate split is the design of Anthropic's Sentry triage quickstart (`managed-agents/sentry` in claude-quickstarts).